A product manager wants to package her team's routines as a Claude plugin but learns best from something real. She also assumes she'll need an engineer to set up compiling and bundling.

Anthropic's `knowledge-work-plugins` repository on GitHub, at github.com/anthropics/knowledge-work-plugins, is the place to look. It holds the role plugins listed in Anthropic's directory, and every one of them is a working instance of the plugin folder layout.

The `productivity` plugin is a compact first read. It consists of a short manifest, an `.mcp.json` (the file where a plugin references its MCP servers), and four skills, and it has no build step. Her own plugin probably won't need one either, since most plugins are only Markdown and JSON.

When she starts writing, she should copy how the example is structured, not what it contains.